The stop reason `schema_enforcement_failed` reports that the output of a Claude API turn never matched the schema. A loop around the streaming beta tool runner in the TypeScript SDK (`@anthropic-ai/sdk`) should stop when it appears and should not retry. The comparison casts `stop_reason` to `string`, and throwing a custom error that the `catch` block rethrows ends the run.

```typescript
class TruncatedToolInput extends Error {}

const message = await messageStream.finalMessage();
if ((message.stop_reason as string) === "schema_enforcement_failed") {
  throw new TruncatedToolInput("output never matched the schema");
}
```